**Q: Where does the `auto` permission policy get set for Claude Managed Agents in Java? On the session?**

It belongs to the agent's toolset, as that toolset's default configuration. The `auto` policy lets a tool call pause for your approval, and Java represents it with `BetaManagedAgentsAutoPolicy`. Pass it to `.permissionPolicy(...)` on a `BetaManagedAgentsAgentToolsetDefaultConfigParams` builder, then hand that to `.defaultConfig(...)` on the toolset:

```java
.addTool(BetaManagedAgentsAgentToolset20260401Params.builder()
    .defaultConfig(BetaManagedAgentsAgentToolsetDefaultConfigParams.builder()
        .permissionPolicy(BetaManagedAgentsAutoPolicy.builder().build())
        .build())
    .build())
```

That `.addTool(...)` call is on `AgentCreateParams.builder()`, whose result goes to `client.beta().agents().create(...)`. All of these classes are imported from `com.anthropic.models.beta.agents`. You need Java SDK 2.63.0 or later, and your event loop has to answer any call that pauses.